**I inherited a service whose tool list includes `code_execution_20250522` and an old text editor tool, calling Claude Haiku 3.5. Which versions should it have on Claude Haiku 5.5?**

Both tools need updating when you come from Claude Haiku 3.5 or earlier:

- **Code execution:** move from `code_execution_20250522` to `code_execution_20250825` or a later version.
- **Text editor:** move to `text_editor_20250728`.

These are extra steps for the older Haiku models, added on top of the changes that every Messages API migration to Claude Haiku 5.5 needs. So the service also gets the Claude Haiku 5.5 model ID for its platform (`claude-haiku-5-5` on the Claude API), recounted tokens, no `temperature`, `top_p` or `top_k`, and `messages` that end with a user turn instead of an assistant turn to continue.